**Recall down, precision up after a code-review migration**

An evaluation shows fewer known bugs being reported after a model switch, while a larger fraction of the reports turn out to be valid. In metric terms, recall fell and precision rose. When the new model is Claude Sonnet 5 and the review prompts and pipeline were tuned for an older model, this pattern is likely a harness effect. It does not indicate weaker capability: Claude Sonnet 5 is better at finding bugs, yet the recall number can still decline at first under the old setup.